**`CLAUDE_JOB_DIR` in Claude Code**

`CLAUDE_JOB_DIR` is an environment variable that every Claude Code background session has, and its value is that session's `~/.claude/jobs/<id>` directory. Shell commands that the session runs can write temporary files to `$CLAUDE_JOB_DIR/tmp` without colliding with sessions running in parallel. Background sessions are the ones listed in agent view, which opens with `claude agents` and is in research preview. The `tmp` directory is removed when the session is deleted.